Daniel works for an equipment integrator and is writing a dashboard that manages the saved hardware profiles for a client's meeting rooms. It needs to list them, open one, make a new one, edit it and remove it.

The partner-built Zoom plugin in Anthropic's knowledge-work-plugins repository covers these Zoom Rooms device profile endpoints in `granular-scopes.md`, which gives the granular OAuth scope (the permission string) for each API endpoint:

| Endpoint | Scope |
|---|---|
| List device profiles | `zoom_rooms:read:list_device_profiles` |
| Get a device profile | `zoom_rooms:read:device_profile` |
| Create a device profile | `zoom_rooms:write:device_profile` |
| Update a device profile | `zoom_rooms:update:device_profile` |
| Delete a device profile | `zoom_rooms:delete:device_profile` |

All five are listed with an `:admin` ending and a `:master` ending, as in `zoom_rooms:update:device_profile:master`. Four scopes share the resource `device_profile`, while listing uses `list_device_profiles`. Creating takes the action `write`, and editing takes `update`.